Getting the actual inputs and outputs of chats in a Claude Enterprise organization is a job for data exports, which a Primary Owner can run. The audit log export is the wrong tool for that need. It carries no chat or project titles and no chat or project content, and the unique identifier of each chat or project is what appears in their place.